Two designers at a houseplant subscription company disagree about a gift picker built on Claude. One wants to narrow what shoppers can submit. The other wants to leave the question box open and show only items from the catalog. Both want the picker classified as non-promptable, and each thinks the other's plan misses the point.

Either direction is valid on Claude Platform. A non-promptable offering needs limits that the product enforces, and the product has to restrict what end customers can send, what they can see, or both. On the input side, the company writes every instruction itself and screens incoming requests. On the output side, structured outputs can have Claude return product IDs that the company's code looks up. The team can choose one side or combine them, but it can't rely on a system prompt alone, because the restriction has to come from the product.